A "Contribution", in the claude-code-playground Individual Contributor License Agreement (CLA) v2.2, is any original work of authorship that the contributor intentionally submits to Anthropic, PBC for inclusion in, or documentation of, any of the products the Company owns or manages. The definition includes modifications or additions to an existing work. The agreement refers to those products owned or managed by Anthropic, PBC as the "Work".